**Blocking an action when an MCP tool hook's call fails**

A Claude Code hook sometimes has to stop an action even when the hook itself fails. Command and HTTP hooks already had a way to do that, and on November 19, 2026, version 2.1.328 gave hooks of the `mcp_tool` kind the same ability. With it set, a failed call means that the action is blocked. The option goes on the hook and is named `onFailure`, with the value `block`:

```json
"onFailure": "block"
```